**Is the compartment ID Console-only?**

*Last time I copied a Claude workspace's compartment ID by hand from the Console. Now there are a dozen workspaces going into an AWS KMS key policy. I assume there's no API for this?*

There is one. Call the Get Workspace endpoint for a workspace and read the `compartment_id` value from the response. It is the same value that the Claude Console shows as **Compartment ID** under **Encryption key** on the Data retention page.

For a customer-managed encryption key (CMEK) limited to specific workspaces, collect `compartment_id` for each of the twelve and put them all in the `kms:EncryptionContext:anthropic:compartment_uuid` list of the `AllowAnthropicCMEKCrypto` statement. Each ID has to be in the policy before the key is attached to its workspace.